"Want me to…?" and "Shall I…?" stall an unattended run, since no one is there to reply. Claude Fable 5 can be told so directly: nobody is following along live, and steps that are reversible and flow from the original request need no approval. The model is also asked to reread its closing paragraph and, if it only plans, asks, lists next steps or promises work, to carry that work out through tool calls. Finishing the task or needing user-only input are the two grounds for stopping. Developers deliver this text as a system reminder for autonomous pipelines.